Of the forty language schools using a quiz-building app, one reports that every attempt to generate a quiz fails. The app's code, cloud credentials and prompts are identical for all of them; only the customer identifier attached to each Claude request differs.

That identifier is a user profile ID, and a restriction or ban on the school's user profile is one possible cause. Amazon Bedrock and Claude Models on Google Cloud (Google managed) can both refuse requests for a user profile that has an open restriction or ban.

The developer should check whether that school's profile has one, in the organization that created it. If the profiles were created on Claude Platform on AWS, they don't always report restrictions or bans, so a clean-looking profile there isn't conclusive. A malformed ID is a separate cause, which Claude Models on Google Cloud (Google managed) rejects with a `400`.